**Lab exercise: one download, three prompts, one Claude batch (Python)**

*Task.* With the Anthropic Python SDK and `claude-opus-5-6`, submit three prompts about the same remote PDF in a single Message Batches API call, fetching the file only once.

*Solution.*

```python
import base64
import anthropic
import httpx2

pdf_url = "https://assets.anthropic.com/m/1cd9d098ac3e6467/original/Claude-3-Model-Card-October-Addendum.pdf"
pdf_data = base64.standard_b64encode(
    httpx2.get(pdf_url, follow_redirects=True).content
).decode("utf-8")

prompts = {
    "win-rates": "Which model has the highest human preference win rates across each use-case?",
    "insights": "Extract 5 key insights from this document.",
    "findings": "What are the key findings in this document?",
}

client = anthropic.Anthropic()
message_batch = client.messages.batches.create(
    requests=[
        {
            "custom_id": custom_id,
            "params": {
                "model": "claude-opus-5-6",
                "max_tokens": 1024,
                "messages": [
                    {
                        "role": "user",
                        "content": [
                            {
                                "type": "document",
                                "source": {
                                    "type": "base64",
                                    "media_type": "application/pdf",
                                    "data": pdf_data,
                                },
                            },
                            {"type": "text", "text": prompt},
                        ],
                    }
                ],
            },
        }
        for custom_id, prompt in prompts.items()
    ]
)
print(message_batch)
```

*Notes on the solution.* The encoding step chains three operations. `httpx2.get` fetches the file with redirects followed, `base64.standard_b64encode` encodes the response's `.content`, and `.decode("utf-8")` yields the string that belongs in `data`.

Every item in `requests` has two keys. The `custom_id` labels that entry, and `params` carries the model, the `max_tokens` value and the `messages` list. Because the dictionary keys serve as identifiers here, no two entries share a `custom_id`.

All three entries refer to the same `pdf_data` variable. Reusing one encoded document across entries of a batch is a supported pattern, so a pointed question and an open-ended extraction prompt can sit side by side.

Within each user message, `content` is a list of two blocks. The `document` block leads, with a `source` that declares `"type": "base64"` and `"media_type": "application/pdf"`. The `text` block holding the prompt follows it, in line with the best practice of placing PDFs before text.